# Rollout memo: account and organization prerequisites in Claude Code

Some Claude Code errors come from the plan, a connected account, or an organization's controls. This memo lists what to confirm before a team adopts `/big-bets` or ultrareview.

**Plan and seat for `/big-bets`.** The `/big-bets` command finds high-value work. It is open to Max, Ultra, and Enterprise plans and to Premium Team seats, and it isn't available on Standard seats. One wording of the refusal is `/big-bets needs a Max, Ultra, or Enterprise plan, or a Premium Team seat`. The command also needs auto mode. A qualifying plan doesn't settle the matter, because two other messages can block it: `Ask your admin to turn on /big-bets` and `Your organization doesn’t allow this upload`.

**GitHub connection for ultrareview.** Ultrareview, run with `/ultrareview` or `/code-review ultra`, clones a repository in the cloud using the GitHub account connected to the person's Claude account. Someone without that connection sees `Ultrareview clones <owner>/<repo> in the cloud with the GitHub account connected to your Claude account, and none is connected`.

**GitHub organization controls.** The organization that owns a repository can have security controls that block Claude. Ask whether any of these are in place, and expect the matching message if so:

| Control | Message |
| :- | :- |
| IP allowlist | `Your GitHub organization has an IP allowlist that is blocking Claude` |
| Single sign-on | `Your GitHub organization requires single sign-on` |
| Conditional Access policy | `Your GitHub organization's identity provider (Microsoft Entra ID) has a Conditional Access policy that is blocking Claude` |